**Getting background code when the session started in another mode**

*My Code Mode session began in `acceptEdits`. I figure I can just resume it in auto mode to get background runs. Correct?*

That can fail. In Claude Code v2.1.331 or later, Claude can keep waiting for the code if you resume a session that first started in a mode other than auto or `bypassPermissions`. Code Mode, the experimental feature where Claude writes JavaScript to make tool calls, calls for a new session in this case. Provided auto mode is available to you, exit and run this command with Code Mode on:

```bash
claude --permission-mode auto
```